Eight requests belong in the first week of an enterprise agent project, according to Anthropic. Two concern access: to production data, and to backend systems and their capacity. One covers the test case schema and data intake, and another the security and compliance requirements. The remaining four are components: an MCP gateway in front of company systems, an agent runtime, an observability platform for run transcripts, and an evaluation harness. The list appears in the article "Don't let infrastructure slow down your agent build."